**Q: I'm new to this. Where does asset-comps look for its information on competing drugs?**

The Research phase of the asset-comps skill, in Anthropic's anthropics/life-sciences repository, lists six sources, each with a purpose:

- ChEMBL supplies drug details, mechanism and target information.
- A trial registry supplies trial design, endpoints and results.
- FDA documents supply approved drug labels and safety information, and are found by web search on accessdata.fda.gov and then fetched.
- PubMed supplies published efficacy and safety data.
- Web search fills gaps and finds conference data and recent news.
- Licensed data supplies pipeline and competitor data, where the user has it.

When subagents do the research, Claude is to tell them which sources to use.